One number is too blunt for a beekeeping app that uploads long hive notes to Claude. The developer wants a dead connection noticed almost at once, while sending the notes is allowed more patience than waiting on incoming data.

The Anthropic Python SDK accepts two kinds of value for `timeout`. A plain float is a number of seconds, as in `anthropic.Anthropic(timeout=20.0)`. For granular control, an `anthropic.Timeout` object takes separate `read`, `write` and `connect` keywords:

```python
import anthropic

client = anthropic.Anthropic(
    timeout=anthropic.Timeout(60.0, read=5.0, write=10.0, connect=2.0),
)
```

Either form replaces the 10-minute default for Claude API requests. Since version 1.0 of `anthropic`, this class is `httpx2.Timeout`; the lookalike `httpx.Timeout` from the `httpx` package is rejected or fails at request time.